Rafael founded a growing firm and still starts every day by piecing together what he needs to know and untangling double-booked meetings. He has no assistant and wonders whether software could take over those two chores.

An executive founder featured in Anthropic's case study of Lindy did this. Lindy is an automation platform with Claude-powered AI agents, and executive assistants are one of its three main categories, covering scheduling and information synthesis. The founder used Lindy to prep daily briefings and manage calendar conflicts, and described the experience this way: "It feels like I'm delegating to a real team member." According to the case study, the arrangement allowed the founder to spend more time on vision, strategy and team development.